**Q: I want Claude to pull in fresh information from the internet through the API. Is that possible, and is there anything I have to switch on first?**

It is possible with Claude's built-in web search tool, which lets Claude search the internet for current or specialized information while answering a user's question. One prerequisite comes before any code: your organization must enable the Web Search tool in the settings console. The setting is at https://platform.claude.com/settings/capabilities. Once it is on, you add the tool's schema (type `web_search_20250305`) to your Claude API calls. Asked about the latest quantum computing developments, for instance, Claude can search the web and answer from the results that come back.